**Work that keeps going after a limit or a denial in Claude Code**

A permission denial leaves a Claude Code subagent (Task tool) free to carry on and try an alternative approach. Hitting the output token limit partway through a response leads to automatic continuation, where an error message used to appear. Anthropic listed these two improvements in the changelog for Claude Code version 2.1.0.